**Why the most powerful key is the wrong one here**

An engineer at a résumé-review service for staffing agencies already has an `sk-ant-admin` key in a tool that manages members and workspaces. She plans to reuse it to register each agency as an end customer, reasoning that an administrator's key must cover that too.

It is the wrong credential. User profiles, which attribute Claude API requests to individual end customers, are a separate API from the Admin API under `/v1/organizations/*`. The `/v1/user_profiles` endpoints on the Claude API do not take an Admin API key. They accept either a Developer API key or a token with the `workspace:developer` scope, and the person or service account behind it must hold the developer role or a higher one.

Her registration code should therefore call `POST /v1/user_profiles` with one of those two credentials, while the admin key stays with the organization-management tool.